# What remains in AWS after an EFS storage stack is deleted

Deleting the CloudFormation stack behind an Enterprise Frontier Safeguards (EFS) bucket on Amazon S3 ends Anthropic's access, and it is not an erasure. The owner reads "Stop using your bucket" in Anthropic's documentation first, then deletes the stack. Four resources outlive it: the bucket, the bucket policy, the lifecycle rules and the KMS key.

**Retained data** stays until the owner deletes it.

**Review files** (cases, summaries, notices and the customer's responses) fall under the lifecycle rule on the `review-` prefix. Its period comes from `ReviewExpiryDays`, "2555" days or about 7 years by default, with 1 to 9999 allowed, counted from the last write or replacement. An expired, replaced or deleted file persists as a noncurrent version for that many days again, or at most 3 for a summary. Removing a review file immediately requires deleting every version. While the stack is in use, the value should exceed the case response time, which Anthropic provides, by at least 8 days, and lowering it can expire files already stored.

**The key** is a rotating `SYMMETRIC_DEFAULT`, `ENCRYPT_DECRYPT` key whose policy gives the account root `kms:*` and lets `s3.amazonaws.com` call `kms:GenerateDataKey` for this account and bucket only, for S3 Inventory reports. Anyone in the account able to create IAM roles, or holding wide S3 and KMS rights, can read transcripts, review files and file metadata and delete files.

**Staff read grants** live in users' own IAM policies rather than in the stack, so list them when planning the exit. A reader holds `s3:GetObject` on `transcripts/` and the review folders, `s3:ListBucket` narrowed by `s3:prefix`, and `kms:Decrypt`, plus `s3:GetObjectVersion` and `s3:ListBucketVersions` for earlier versions. No such grant should reach other folders, because the same key encrypts retained data.